A continuous improvement engineer compares output at two plants, one whose day starts at 07:00 and one whose day starts at 06:00. He worries that one plant's cutoff will quietly be used on the other's numbers. That failure, one plant's shift boundary silently applied to another, is what the site structure of the Claude for Manufacturing config profile exists to prevent. The profile is the plugin's plant setup file, with shared values at the top level and per-site overrides in site blocks.

It gives skills two instructions. A skill reading a site-scoped value must resolve it through the site block first and only then fall back to the shared value. For a run like the engineer's, the rule reads: "When a run spans more than one site, ask which site rather than resolving to the default."